**What Anthropic Sandbox Runtime needs on each platform: a comparison**

Anthropic Sandbox Runtime (srt) restricts the filesystem and network access of processes, and its requirements differ by operating system.

| Platform | Mechanism | What to install |
|---|---|---|
| macOS | `sandbox-exec` | No additional dependencies |
| Windows (alpha) | Bundled `srt-win.exe` helper | No additional dependencies, but a one-time elevated `windows-install` step |
| Linux | `bubblewrap` | `bubblewrap`, `socat`, `ripgrep` |

On Windows, the npm package carries `srt-win.exe` for both x64 and arm64. Support there is alpha. A sandboxed process runs under its own local user account, `srt-sandbox`, and three native primitives separate it from the calling user: a Windows Filtering Platform (WFP) egress fence keyed on that account's security identifier (SID), a write-restricted token, and explicit access control entries (ACEs) that grant or deny access to configured filesystem paths.

Linux is where the processor architecture matters. Pre-generated seccomp BPF filters, which restrict system calls, ship for x86-64 and arm. Only on another architecture, where no such filter is available, are a C compiler (`gcc` or `clang`) and the seccomp development files needed:

```bash
apt-get install gcc libseccomp-dev    # Ubuntu/Debian
dnf install gcc libseccomp-devel      # Fedora
pacman -S gcc libseccomp              # Arch
```

The bubblewrap version matters too when no seccomp helper is in the chain, whether because the architecture has none or because `allowAllUnixSockets` is set. srt then passes `--disable-userns` to bubblewrap, which blocks only the creation of a new user namespace, failing it with `ENOSPC` (`No space left on device`). That fallback works with a non-setuid bubblewrap at 0.8.0 or later and `enableWeakerNestedSandbox` off. Otherwise namespaces go unlimited, with one logged warning per process.